**What the Okta app's private key signs**

A workload whose Okta service app uses `private_key_jwt` authentication stores no shared secret. It constructs an RFC 7523 JWT, signs it with the app's private key and includes it in the request to Okta's `/v1/token` endpoint. The same request declares the kind of proof by setting `client_assertion_type` to `urn:ietf:params:oauth:client-assertion-type:jwt-bearer`. Okta answers with the access token that Workload Identity Federation later exchanges for Claude API access. The field holding the signed JWT is `client_assertion`, shown here in Python with a developer-written helper:

```python
"client_assertion": build_signed_client_assertion(),
```